While planning a reading app for language learners, a developer starts sketching a "translate" tool and a "summarize" tool for Claude to call. A user pastes a passage, asks one question, and reads the answer.

Tool use in the Claude API, where Claude requests an operation and code runs it, doesn't fit here for two reasons. First, Claude can answer from training alone: summarization, translation and general-knowledge questions need no tool round trip. Second, the interaction is one-shot Q&A with no side effects. With nothing to run, a tool has nothing to do.

The app should send the passage and the question as a plain request, with no `tools` array, and show the text that comes back. A tool would fit a later feature such as saving a word to the learner's account, since that updates a record.